**What an app inside a Claude conversation can contact, and where it runs**

External domains needed by a connector's app must be declared ahead of time by the connector. Claude applies this rule to any app that a connected service, such as a task tracker or analytics tool, displays in a conversation. These apps come from interactive connectors and are built by each connector's own developer. Claude also restricts where such an app executes by running it in a sandboxed frame.